A cross-posted request in Claude Managed Agents (beta) is a subagent's call for client action that also appears on the session's primary thread. It arises when a tool call has paused for approval, under `always_ask` or under `auto` with no determination, or when a custom tool result is needed. The request's `session_thread_id` names the thread where it began. Because of this, a client serves approvals and custom tools from the session stream and has no need to open each subagent's thread stream.